**I'm an admin-type person here, yet Tunnels isn't in my claude.ai Organization settings. Before I file a ticket, what should I rule out?**

Check three things. First, your role must be Owner (Owner or Primary Owner). Second, the organization must be on the Enterprise plan. Third, no compliance configuration may rule out tunnels. The same checks apply when the link to the **Tunnels** page opens another settings page.

If all of them pass and the page is still missing, ask your Anthropic account team for access to MCP tunnels.

A related state can look like a bug but isn't one: a **Tunnels** page that allows only archiving and revoking. That is expected when your organization has lost the use of tunnels.